**Finding a Google Doc that a Cowork thread worked on**

After a thread in a Cowork project writes a new Google Doc or edits an existing one, there are two ways to reach it, and the same holds for other documents stored elsewhere. One is the card you receive, which links to the document. The other is the list under **Context**. Both depend on the project coordinator being on in an organization that runs Claude Desktop with its own model provider.